Support staff need a way to reproduce the allow, warn or block decisions made from Zoom Probe SDK diagnostics. To make that possible, each final report should be logged along with the version of the readiness policy, which is the versioned set of thresholds behind those decisions. The recommendation comes from the probe-sdk skill in the partner-built Zoom plugin, found in the anthropics/knowledge-work-plugins repository.